**An approval rule that never seems to match**

Lena, a grant writer, uses the PDF routine synced from her claude.ai account inside Claude Code. She added the allow rule `Skill(anthropic *)`, yet the `Use skill` prompt keeps appearing.

Claude Code matches an allow rule only against the skill's own name and the name in Claude's invocation. To approve a synced skill without a prompt, the rule has to use the name that its `Use skill` prompt shows. Lena's skill appears as `anthropic-skills:pdf`, inside the reserved `anthropic-skills` namespace, and a prefix outside that namespace, such as `anthropic *`, doesn't match the names within it. Either of these allow rules works:

```text
Skill(anthropic-skills:pdf)
Skill(anthropic-skills *)
```

The first approves only the synced `pdf` skill. The second approves every synced skill in that namespace.